A private key left in a working directory is the loose end after you create the `tunnel-ca` Secret for a Claude Enterprise MCP tunnel on Kubernetes. Consider two clusters that share one certificate authority (CA) under the "Your own CA" option. For the first cluster, the engineer generated the CA, so the key moves out of the directory where it was made and into the secrets manager. For the second, the engineer reused that CA, so the working copy gets deleted. In both cases the file in question is `ca.key`.